The SDK Upgrade Workflow in the partner-built Zoom plugin for Claude has eight steps, in this order:

1. Scope the upgrade lane (one product and platform).
2. Locate the platform-specific RSS feed.
3. Build the release ledger (the list of releases between the current and target versions).
4. Plan upgrade hops (the version jumps).
5. Extract required actions per hop.
6. Apply compatibility guards.
7. Validate each hop before continuing.
8. Produce the final upgrade package.